**Support FAQ: "Can you bill our other Claude organization instead?"**

These answers are for support staff at a platform that uses Linked billing, the Claude Platform OAuth feature that bills a customer's requests to the customer's own Claude organization. Claude Platform OAuth is a Beta Service: endpoints, parameters and behavior can change, and it might not be suitable for production use. A *connection* is the record that ties the customer's organization to their *user profile* in your organization.

**The customer opened the approval page and sees only their current organization. Is something broken?**
No. As long as the connection is active, the approval page offers just the organization that is already linked. Switching organizations requires unlinking the customer and then linking them again.

**Will their usage be interrupted?**
Yes. Requests that bill the customer are refused from the moment of the unlink until your back end exchanges the code from an approval for the other organization.

**When should we schedule it?**
Wait until someone who holds the Admin or Billing role in the *other* organization is ready to approve.

**What happens during the switch?**
Your team unlinks the customer, a step that it skips if the customer has already removed your app on their Linked platforms page. The customer is then sent to approve with the same user profile and the same scope, and the approver picks the other organization. Your back end saves the new `connection_id` over the old one, along with the new OAuth tokens if your app uses them. The profile reads **Linked** again, now through the other organization.

**They set a spend cap for our app. Does it follow them?**
It does not. The cap that the first organization had for your app stays behind and doesn't carry over to the second organization.